**We're normalizing stored Claude Managed Agents events into one schema. What policy should I fill in for records that predate `evaluation`?**

Infer it from the outcome. Tool-use events recorded before the `evaluation` field existed have no such object, so read `evaluated_permission: "allow"` as the `always_allow` policy and `"ask"` as the `always_ask` policy. In Python, with each event as a dict:

```python
LEGACY = {"allow": "always_allow", "ask": "always_ask"}

def policy(event):
    if "evaluation" in event:
        return event["evaluation"]["type"]
    return LEGACY.get(event.get("evaluated_permission"))
```

The mapping leaves out `"deny"` on purpose. A `"deny"` with no `evaluation` is what the server records when the agent names a tool that isn't enabled in the session, and no policy was evaluated for that call.